**Reference card: four signs that the grader, not the model, is moving the score**

Differences between variants in a Claude API eval can come from the scoring step. Each row pairs a cheap test with the reading that calls for action.

| Test | Warning sign | Response |
|---|---|---|
| Grade one output twice | The result changes | Measure the variance and report it |
| Read a handful of outputs marked wrong | More than roughly one in ten look like grader errors | Fix the grader before any full pass |
| Compare an LLM judge with human labels | Agreement well below ~90% on clear-cut cases | Iterate on the judge prompt |
| Inspect how pairs are ordered | One variant always sits in the same slot | Randomise A/B per case, or score both orders and average |

**Repeat grading.** The output is identical in both runs, so a changed result can only be grader variance, which adds to the model's own variance.

**Reading failures.** Above the one-in-ten level, a variant can lead simply because its outputs match what the grader fails to see properly.

**Human agreement.** An LLM judge is a model that scores outputs. The ~90% benchmark refers to clear-cut cases, and a judge far short of it should not yet steer changes. Report the figure, because it is what allows a cautious owner to trust a taste metric graded by a judge in the first place.

**Pair order.** In pairwise comparison the judge sees two responses, A and B, and may be swayed by placement. This is position bias, and either of the two listed remedies addresses it.